If each team in a Claude Console organization works in its own workspace, charging teams for their Claude spending comes down to splitting costs along workspace lines. One group needs special handling: the default workspace is reported with `workspace_id` equal to `null`, for usage and for costs alike. The split is requested from the legacy Usage and Cost API's endpoint `/v1/organizations/cost_report` by passing `group_by[]=workspace_id`, and `group_by[]=description` may optionally accompany it.

```bash
curl "https://api.anthropic.com/v1/organizations/cost_report?\
starting_at=2025-01-01T00:00:00Z&\
ending_at=2025-01-31T00:00:00Z&\
group_by[]=workspace_id" \
  -H "anthropic-version: 2026-10-21" \
  -H "x-api-key: $ANTHROPIC_ADMIN_KEY"
```